**Q: Bottom line: how did a session go with clearing, compaction and memory all on?**

It completed. In the Claude Cookbook's context engineering guide (March 20, 2026), a research agent on the Claude API read eight review files on model organisms and finished in 13 turns. The recorded peak context was 169,938 tokens, and the final context was 13,749 tokens. The session logged 10 context events: one compaction (`compact_20260112`, which summarizes the conversation) at turn 5, and nine tool-result clearings (`clear_tool_uses_20250919`, which drops old tool results) across turns 5 through 13. The memory tool held the agent's notes in `/memories` throughout.

The run used `betas=["context-management-2025-06-27", "compact-2026-01-12"]` and thresholds tuned for demo visibility, so the numbers describe that one session and are not a production benchmark.